The `oauth2_jwt_bearer` auth type of a Claude Tag Bundle credential sends an access token that Claude Tag gets with a signed JWT (RFC 7523). The Claude API's beta Create Bundle Credential endpoint requires four fields for it. `audience` is the `aud` claim and `issuer` is the `iss` claim. `private_key` is an unencrypted RSA private key in PEM format and is never returned. `token_endpoint` is the HTTPS URL that exchanges the JWT for an access token.

```json
"auth": {
  "type": "oauth2_jwt_bearer",
  "audience": "https://auth.example.com",
  "issuer": "client-123",
  "private_key": "<unencrypted RSA key, PEM>",
  "token_endpoint": "https://auth.example.com/token"
}
```